**Do strict tools get different data retention from JSON outputs?**

*I add `strict: true` to a few tool definitions and wondered whether that changes what is kept under ZDR.*

It doesn't change anything. Strict tool use runs through the same grammar pipeline as the rest of Claude's structured outputs feature, so the same zero data retention (ZDR) terms cover both. Your prompts aren't stored, and neither are Claude's outputs. The single cached item is the JSON schema, which is held for up to 24 hours counted from the last time it was used. ZDR eligibility for structured outputs is listed as qualified rather than unconditional, and restrictions apply to Covered Models.